An operations engineer switches on structured audit logging for her agent sandboxes, sends a network request, and goes looking for the output file. Nothing is there, and nothing has complained.

The openshell-policy project in anthropics/claude-quickstarts reported this behavior on NVIDIA OpenShell 0.1.2 under the docker driver: OCSF JSON, the structured form of OpenShell's audit events, was never written. The project enabled it globally, created a sandbox and made a request from it:

```
openshell settings set --global --key ocsf_json_enabled --value true
```

The supervisor logged `OCSF JSONL logging toggled`, yet no `/var/log/openshell-ocsf.*.log` existed in either the supervisor or the workload container, and no error was logged. On that version and driver, the toggle message did not mean a file had been created, so she should check for the file itself.